The road trip planner is an example app for Claude Managed Agents, Anthropic's hosted runtime for stateful, tool-using agents. It used to sit in the anthropics/claude-cookbooks repository under `managed_agents/roadtrip_planner`, but it has moved out of that repository. Its current home is the anthropics/claude-quickstarts repository, at the path `managed-agents/roadtrip-planner` on the `main` branch:

```
https://github.com/anthropics/claude-quickstarts/tree/main/managed-agents/roadtrip-planner
```